**We built our Claude OAuth app for internal staff only. What happens to them when we open it up for connector sign-ups?**

Some of them might lose sign-in for a while. An app whose **Who can link** setting (on the **Settings** tab in the Claude Console) is **Limited to your organization** has to be opened to other people to get it ready for sign-up from your connector. Opening it can stop organization members who aren't test users from signing in until Anthropic approves the app. Plan around that gap before you change the setting, especially if staff rely on the app. Signing in with Claude is in beta and might not be suitable for production use.